**Q: Our Claude apps gateway sends inference through an internal proxy, and the proxy decides routing based on a header. Can the gateway add that header for us?**

Yes. In `gateway.yaml`, the file that configures a Claude apps gateway, each entry under `upstreams` (a destination for model requests) can take a `headers:` map. The gateway adds those fixed headers to the requests it sends to that one upstream. The option is meant for cases like yours, where a proxy you run in front of the provider routes or attributes traffic by a header.

Two cautions apply. The provider receives the headers too unless your proxy removes them. Also, `headers:` requires Claude Code v2.1.277 or later on every gateway replica, so upgrade all of them first.